A firmware company's internal Q&A bot sends fast mode requests (`speed="fast"`) to `claude-opus-5-5`. Its engineer assumed that a declined request could go to another model exactly as it was.

On Claude Platform, a refused request may need changes before a fallback model, the model that takes it over, receives it. Anthropic's "Fallback models" reference lists what to change. The `speed` field is one case. With the Python SDK's client-side middleware, an entry that leaves `speed` out retries at `"fast"`, which returns a 400 error on a model with no fast mode. Set it to `None`, not `"standard"`:

```python
from anthropic import Anthropic, BetaRefusalFallbackMiddleware

client = Anthropic(
    middleware=[
        # None removes speed from the retry
        BetaRefusalFallbackMiddleware([{"model": "claude-opus-4-8", "speed": None}]),
    ],
)
```

This client sends a refused fast mode request to Claude Opus 4.8 at standard speed. In your own retry code, delete `speed` instead, and keep it only where you have fast mode on the fallback model.